**Q: I removed a colleague's SSH key from our build machine, and now the log keeps filling with failed logins for her account. She uses Claude Desktop. Could that be the cause?**

It could. Claude Desktop's SSH sessions run Claude Code on a remote machine. While a task still runs on a machine that refuses the user's key, Desktop keeps trying to log in, and each try is recorded as a failed login in the SSH server's log.

If she had a task running on the build machine when it began refusing her key, a series of failures is what Desktop would produce. A login from Claude Desktop looks like one from a terminal in that log, so check whether a task of hers is still running there.